A sheet music publisher has two services that request long practice method books from Claude. One parses streaming events with its own code, and the other uses the Python SDK. Both need a clean response object after the output is cut short.

With Resumable Messages (Claude API beta, header `resumption-2026-10-08`), each request should be streamed, like other long requests. The hand-written parser builds the response from the stream events, and it leaves out of `content` any block that closes with `incomplete: true`. The SDK service reads the final message instead, which has the same fields as a response without streaming:

```python
import anthropic

client = anthropic.Anthropic()

with client.beta.messages.stream(
    model="claude-opus-5-6",
    max_tokens=32768,
    messages=[{"role": "user", "content": "Write a complete piano method book."}],
    resumption={"type": "enabled"},
    betas=["resumption-2026-10-08"],
) as stream:
    response = stream.get_final_message()
```

Either way, `content` ends up with complete blocks only, and those blocks go back with the resumption token.